# How to match a Safety Case to your own request logs

A Safety Case is the JSON file that Anthropic writes to your Case bucket under Enterprise Frontier Safeguards (beta) when it wants a set of messages investigated. A new one arrives in this shape:

```json
{
  "schema_version": 1,
  "id": "rvc_01Hq3Zt8KpWv5NcR2yLbXs7D",
  "status": { "type": "open" },
  "created_at": "2026-11-23T18:42:07Z",
  "updated_at": "2026-11-23T18:42:07Z",
  "workspace_id": "wrkspc_01AbCdEfGhJkLmNpQrStUvWx",
  "policy_categories": ["cyber"],
  "enforcement_action": null,
  "transcripts": [
    {
      "item_id": "msg_01XFDUDYJgAACzvnptvVoYEL",
      "object_key": "transcripts/flagged/4da8b33b-8235-3151-ffb5-1e5cc2230505/MESSAGE_SOURCE_PUBLIC_API_SAMPLING_CALL-msg_01XFDUDYJgAACzvnptvVoYEL.json"
    }
  ],
  "derived_data_object_keys": []
}
```

`status` carries no `reason` while the case is open, and a later `schema_version` can bring extra fields.

1. **Join on `item_id`.** It is the `id` of the Messages API response, so a log that recorded response IDs can be searched with it directly.
2. **Treat `user_profile_id` as optional.** The entry above has none. Anthropic can omit the key even when your request included a user profile.
3. **Take the workspace from `workspace_id`.** That field holds the `wrkspc_` ID. The folder `4da8b33b-8235-3151-ffb5-1e5cc2230505` in `object_key` is the workspace's UUID, a different identifier. When the messages name no workspace, the field is `null` and the folder is `default`.
4. **Fetch the Transcript if one exists.** A Transcript is a readable copy of the message. `object_key` is `null` when Anthropic kept no copy, and the object can also be absent.
5. **Copy what you will need later.** On Amazon S3, Transcripts under `transcripts/flagged/` expire after up to 30 days, while the Safety Case file lasts 2,555 days (about 7 years) by default. Put the copies in other storage. Editing lifecycle rules is the wrong fix, because a bucket that lacks a required rule or adds an expiry rule fails **Test setup** or a later check.